**New session or existing session: what fills the context window**

An always-on agent works in short runs, and each run takes place inside a session, the transcript of messages and tool calls. Anthropic's guide "Building always-on agents" describes what the two kinds of session contain when a run begins.

| | New session | Existing session |
|---|---|---|
| System prompt, tool definitions, memory files | Loaded | Loaded |
| Messages and tool calls from earlier runs | Absent | Brought back |

The first row is the context "overhead", which the agent loads before doing any work. A new session starts with only this overhead and the events that triggered the run. Since every run includes it, Anthropic recommends keeping it lean and using prompt caching to lower costs.

Two kinds of memory are represented at the start of a run by an index alone. Task progress is kept as one file per ongoing task, covering what has been done and what is left, and only the index of those files is loaded up front. User notes, which hold things like the user's role, preferences or corrections, can start as a single file and become several small files as they grow, and at that point they are also loaded as an index. In both cases the agent pulls individual files into context when it needs more detail.

An existing session grows, because its whole transcript returns on each run. When it becomes too long, a developer has two options: compact the older messages, which turns the older transcript into a summary, or start a new session. Each approach loses detail, so the guide says that anything that needs to persist should be saved to memory along the way.